A grant-writing product has an agent whose drafts are assessed round by round. The developer wants the interface to refresh after each assessment, and also wants job titles in the sidebar to stay current when a colleague renames one.

Two session webhooks in Claude Managed Agents (beta) cover these needs. `session.outcome_evaluation_ended` fires when outcome evaluation for a single iteration completes, so it marks the end of one round's evaluation. `session.updated` fires when session properties change, for example when the name or configuration is updated.

The developer subscribes the endpoint to both event types. Neither delivery includes the new title or the evaluation details, because webhook events return only the event `type` and `id`. The handler makes a `GET` call for the object and updates the interface from that response.